**We've always rewritten the system prompt between steps of our Python tool runner agent. Does that pattern still work in current Anthropic SDKs?**

Not while the runner is on a message thread. In releases with the thread helper (Python `anthropic` 2.2.0 or later), the beta tool runner uses this beta Messages API feature by default on platforms that support it, and `system` and `tools` can't change between a thread's turns.

Either create a new runner, which means a new thread, for the change, or create the runner with `tool_runner(..., thread=False)`. If the conversation carries over, watch its thinking blocks. On some models, such as Claude Opus 5.6, Claude Sonnet 5.6 and Claude Haiku 5.5, the change invalidates earlier `thinking` and `redacted_thinking` blocks and can cause a 400. Leave all of them out, and the model answers without that earlier reasoning.